Estimators at a roofing contractor consult a Claude-based bid tool roughly every quarter hour. By then the stored materials catalog has expired, replies start slowly, and busy afternoons brush against the rate limit.

Prompt caching uses a 5-minute lifetime by default. A 1-hour duration is offered at additional cost on every platform that supports prompt caching, and it suits three situations, all of which apply here:

- The prompt is likely reused less often than every 5 minutes but more often than every hour.
- Latency matters and follow-up prompts might arrive after more than 5 minutes.
- Better rate limit utilization is wanted, since cache hits are not deducted against the rate limit.

In the Messages API, the catalog block gets a `ttl` value:

```json
"cache_control": {
  "type": "ephemeral",
  "ttl": "1h"
}
```

A prompt sent regularly, more often than every 5 minutes, should stay on the 5-minute cache, which refreshes at no additional charge.